The What-to-Expect Memo is output C of the prospect-intake skill in Anthropic's Claude for Financial Advisors plugin. It is a brief, friendly note written for the prospect, a potential client of the advisor, and it follows the template `templates/what-to-expect-template.md`. The memo has three parts. What We Received lists the files and accounts reviewed. What Happens Next says the full proposal is now being prepared from the intake. Who You'll Hear From, and When gives the next point of contact and the timeline, both supplied by the advisor.